Priya manages releases for a mobile team whose code lives in GitLab. Every morning she opens several tabs to see which builds failed overnight and which merge requests are waiting, then pastes summaries into the team channel by hand.

Claude Tag's GitLab connector fits this routine. Once an admin connects GitLab, Claude can read repository contents, manage issues, review and comment on merge requests, and check pipeline status from any channel where the connector applies. Priya can mention `@Claude` in such a channel and ask for the status of a project's pipelines or a review of an open merge request.

All of this runs through the GitLab API. The connector uses the personal access token of a GitLab account created for Claude, and the token's scope and that account's role decide which calls succeed. The token does not authenticate git, so pushing over HTTPS fails.